# `/write-query` With and Without a Data Warehouse Connection

The `/write-query` skill in Anthropic's Data Analyst plugin, published in the anthropics/knowledge-work-plugins repository, writes SQL from a description of the data a user needs. Its six steps are to understand the request, determine the SQL dialect, discover the schema, write the query, present the query, and offer to execute it. Two of those steps depend on whether a data warehouse MCP server is connected, the link through which Claude can query a warehouse directly.

| Step | Warehouse connected | No warehouse connected |
|---|---|---|
| Discover the schema | Claude examines the warehouse before writing. | The step's condition is not met. |
| Offer to execute | Claude offers to run the query and analyze the results. | The user can copy-paste the query and run it. |

Schema discovery, when it applies, consists of four actions. Claude searches for tables relevant to the user's description, then inspects their column names, types and relationships. It checks for partitioning or clustering keys that affect performance. Lastly, it looks for pre-built views or materialized views that might make the query simpler.

A connection does not force execution. The skill frames the last step as an offer, and a user who wants to run the SQL independently has a query that is ready to copy-paste.

The skill's tips for users carry no connection condition. Users should name the SQL dialect at the start and give table names when they know them; otherwise Claude helps locate them. They should also say whether the query is one-time or needs to be idempotent (safe to re-run), and whether a recurring query should be parameterized for date ranges.